**Q: I've been treating a null `previous_value` on Claude Desktop folder list changes as "first time the lists were saved". Safe assumption?**

No, that covers only one of three cases. In a `claude_desktop_allowed_folders_changed` update from the Compliance API activity feed (`GET /v1/compliance/activities`), `previous_value` holds the folder lists for "Allow only the folders on the list" as they stood immediately before the change. It is null when no lists were saved before, when the earlier lists could not be read, or when another save of the lists happened at the same time. In those last two cases, the entry may record no real change at all. The `current_value`, which describes the lists after the change, is always set.